Swapping one secret for another is not how a raw HTTP client moves to OAuth on the Claude API. An API key and an OAuth token are sent under different headers, so a curl or httpx script being converted needs its header line rewritten. Remove `x-api-key:`, which the script used for the key, and send the OAuth token under `Authorization: Bearer`.